**When a new Claude model is too wordy, too terse or sounds different**

A user who switches models after a deprecation may find the newer Claude model talks more than they like, talks less, or takes another tone. These traits can be adjusted for one conversation, for one project, or for the whole account. The tools for doing so are the personalization strategies Anthropic recommends: enabling memory, letting Claude search past chats, and using projects. Anthropic likens their use to offering the new model feedback.